**Q: Which OS and CPU platforms were the Claude Enterprise MCP tunnel 3.0.0 images built for? I need to pick a node pool.**

Two platforms: `linux/amd64` and `linux/arm64`. Release 3.0.0 of the MCP tunnel stack, dated December 15, 2026, published its images for both.

That covers each image in the release:

- `tunnel-gateway` `v1.0.0`, the proxy image, which also ran the setup component
- `tunnel-client` `v0.4.9`, the tunnel client image

A Linux node pool on either architecture matches what 3.0.0 was published for, so choose whichever of the two suits your Kubernetes cluster and deploy there with Helm. The same two platforms apply if you run those images on a Linux host with Docker Compose.